Claude Whiteboards (beta) can be launched from the Artifacts tab in three steps. First, go to the Artifacts tab; if you have the new look, open "Library," click "New," and select "More." Second, select the Whiteboards tile, whose label reads "Whiteboard." Third, describe what you want to work through, or dictate it into the chat box, and send it to Claude.